**Validation error: `hello-tabs.count is not declared`**

An error such as `hello-tabs.count is not declared` comes from `claude plugin validate` when it checks a Claude Code mod. The part before the dot is the plugin's name and the part after it is the value's key. It means the module uses that value in reactive state, for example through `atom({ plugin: 'hello-tabs', key: 'count' }, 0)`, while the type declaration file has no entry for it. Adding `count: number` under `'hello-tabs'` in the `PluginState` interface resolves it. The requirement applies to every value kept in `$.state`.